**Troubleshooting the access request for end-customer ZDR on Amazon Bedrock**

These entries cover problems while enrolling an AWS account in zero data retention (ZDR) for end customers, the customers a company serves with Claude through Amazon Bedrock.

**`FeatureEnabled` comes back from this command:**

```bash
aws iam enable-outbound-web-identity-federation
```

Nothing is wrong. The command switches on outbound identity federation, through which AWS vouches to Anthropic that the account belongs to you, and the error says it's already active.

**`ResourceNotFoundException` comes back instead of an `applicationToken`:**

```bash
aws bedrock start-trusted-access-program-account-application \
  --program-identifier anthropic-zdr-platform \
  --region us-east-1
```

AWS isn't offering the program to this account. Give the AWS account ID to your Anthropic account team.

**The admin ran past 10 minutes in the Anthropic Verification Portal.** Go back to AWS and request access again.

**The portal says the account is linked to a different organization.** Check where your user profiles are. If that other organization holds them, make a new access request in AWS and sign in to that organization this time. If it doesn't, the Anthropic account team has to help.

**The Platform Zero Data Retention terms aren't displayed.** Contact the account team.

**Approval hasn't arrived.** Anthropic approves the AWS account itself, which says nothing about your end customers. A wait of a few minutes after accepting the terms is normal; beyond an hour, contact the account team. Even with approval, hold off on opting in until eligible end customers are checked and marked and ineligible traffic has left the account.